For a trip-planning service, each traveler's request is a running job with follow-ups: find routes, compare them, revise after feedback. The developer needs something that represents one such job and reports what happens along the way. In Claude Managed Agents this is the Session, at `/v1/sessions`, a stateful interaction with an agent. A session brings together three things. It references an agent by ID, which must already have been created with `POST /v1/agents`. It names an environment, the template that configures container provisioning. It also includes initial instructions, such as the traveler's dates and destinations. The session produces an event stream, which the service reads to follow the work. A revision from the traveler goes into the same session as a `user.message` event.